**Q: Deliverables for the Zapier, RPA and export options in Claude for Manufacturing?**

These are the bottom three tiers of the custom-connector skill's seven-tier access ladder.

Tier 5, the Zapier bridge, yields a specification for the Zap (the Zapier automation) covering trigger, filter, action, field mapping and destination, plus a cost estimate at the customer's volume. The customer builds it in Zapier's UI.

Tier 6, screen-level automation (RPA), yields a recommendation against it with the specific reasons. The person's job there is listed as "Nothing, preferably."

Tier 7, the export contract, yields a complete export specification: fields, types, format, cadence, naming and landing path. The customer's IT builds the scheduled export from it.